**Change one thing: variations on a tunneled Messages API request in Python**

This Python SDK call asks `claude-opus-5-6` to use a private MCP server named `echo`, reached through an MCP tunnel on Claude Platform (research preview).

```python
import anthropic

client = anthropic.Anthropic()

response = client.beta.messages.create(
    model="claude-opus-5-6",
    max_tokens=1000,
    messages=[{"role": "user", "content": "Use the hello tool to greet tunnel."}],
    mcp_servers=[
        {
            "type": "url",
            "url": "https://echo.YOUR_TUNNEL_DOMAIN_HERE/mcp",
            "name": "echo",
        }
    ],
    tools=[{"type": "mcp_toolset", "mcp_server_name": "echo"}],
    betas=["mcp-client-2025-11-20"],
)
```

**You rename the server.** Edit two places. The `mcp_servers` entry declares the server under `name`, and the `mcp_toolset` entry in `tools` refers to it through `mcp_server_name`.

**You replace the upstream software.** Revisit the path. `/mcp` is where FastMCP's `streamable-http` transport serves; a different server might use `/` or a custom path, so read its documentation. The tunnel's proxy passes the path along untouched. The host keeps the form `<subdomain>.<your-tunnel-domain>`, which comes from the tunnel.

**You point the call at a public remote MCP server.** The `url` is the one tunnel-specific value. The body and the `anthropic-beta` header already follow the standard MCP connector format.

**You consider adding `mcp-tunnels-2026-06-22`.** That beta belongs to the Tunnels API and is separate from the MCP connector beta shown here.

**You switch to a Developer API key scoped to the whole organization.** Set the `anthropic-workspace-id` header to the workspace in which the tunnel was created. A Developer API key scoped to that workspace is accepted without that step, and so is a CLI sign-in token for the same workspace.